**We're an Azure shop. The other clouds take a bucket name, so what do I fill in for Blob Storage?**

Azure takes an account and a container. For self-hosted Claude Managed Agents on Kubernetes, put them under `server.config.files.store` in the server values file, with `backend: azure`:

```yaml
server:
  config:
    files:
      store:
        backend: azure
        azure: {account: acmecmafiles, container: files}
```

Here `acmecmafiles` and `files` are example values, so substitute your own. The server's workload identity needs the Storage Blob Data Contributor role. Naming this file store, the place that holds file contents, turns on the Files API, which is in preview on self-hosted servers. Add 1 GiB of server memory in the same change, and give only this deployment access to the store.